**When to assemble streamed tool input yourself**

Two circumstances call for writing your own code to collect tool input from a Claude Messages API stream. One is wanting complete control over the assembly of the input. The other is working with an SDK that offers nothing to do the job. In those cases, append the `partial_json` string from each `input_json_delta` event and parse the total when the block closes. Otherwise the work can go to the SDK's accumulator helper, which builds the tool input from the fragments on your behalf.